**A booking tool with a nested address and a fussy date format**

Such a tool combines traits that mark a complex Claude API tool: an object inside an object and an input whose exact format matters. Optional parameters are a third trait of this kind. For any of them, consider giving Claude finished samples of correct input in the tool's definition. Write each sample as an object, make sure it validates against the tool's `input_schema` (the JSON Schema for its parameters), and collect the samples in an array. The field that takes this array is `input_examples`.